**Streamed Claude API output: buffer it all, then process?**

*My habit from other request/response APIs is to collect the full body before I touch it. Do I need to do the same with a streamed Claude response?*

You don't. Streaming means the Claude API begins delivering the response before generation is complete, and your application can work with each part as soon as it comes in. Two typical uses are updating the user interface so that the visible text grows in real time, and running other tasks in parallel while the remainder of the answer is still on its way.

If you hold everything back until the last piece lands, your users won't see the output in real time, and that live display is what improves perceived responsiveness.